Description, as defined in Claude Academy's AI Fluency for Small Businesses course, is the skill of communicating a vision so that the model can act on it. In practice it means telling the AI what good looks like. The tool for doing so is prompting that is clear, specific and well structured, which translates the user's vision into terms the model can work from.